Agents that need up to 2.5x more output tokens per second have to run on an Opus model, since Managed Agents lists neither Claude Fable 5.2 nor Claude Mythos 5.2 for the faster speed. On Claude Models on Google Cloud (Anthropic managed), Claude Opus 5.6 and Claude Opus 5.5 both have it available. The Claude API has it available for Claude Opus 5.5 and in research preview for Claude Opus 5. To switch on this feature, fast mode, put `speed: "fast"` on the agent's model object.